**Q: I launch Claude Code with `--fallback-model`. Once it kicks in, I'm on the fallback for the rest of the session, right? `/model` still lists my main model, which confuses me.**

That assumption is mistaken, and `/model` is telling you the truth. A fallback set with `--fallback-model` steps in after an availability error and handles only that one turn. It does not take over the session.

Because the switch is limited to a single turn, Claude Code reports it as a notice in the transcript and not as a change to what `/model` displays. If you want to know whether the configured fallback answered a particular turn, look through the transcript for that notice instead of relying on `/model`.